**Q: My CITE-seq antibody panel includes isotype controls. I expect those to have low counts. Is that a reasonable check before fitting totalVI?**

It is. Isotype controls should have low counts, and the totalVI reference in the scvi-tools skill of Anthropic's Bio-Research plugin makes this part of its protein quality control. It first prints the minimum and maximum protein counts per cell. Then it prints the mean count of every protein whose name contains "isotype" or "control":

```python
protein_counts = adata.obsm["protein_expression"]
print(f"Protein counts per cell: min={protein_counts.sum(1).min():.0f}, max={protein_counts.sum(1).max():.0f}")

protein_names = adata.uns["protein_names"]
for i, name in enumerate(protein_names):
    if 'isotype' in name.lower() or 'control' in name.lower():
        print(f"{name}: mean={protein_counts[:, i].mean():.1f}")
```

Because names are lowercased before matching, capitalization does not affect which proteins are reported.